`Skills` is the list on `ContainerParams` that holds `SkillParams` objects when Agent Skills are used through the Claude API C# SDK. The request pairs that container with the code execution tool class `CodeExecutionTool20260521` and is non-beta, so it goes through `client.Messages.*`. Afterwards, `client.Files.Download(fileId)` fetches the output file, and calling `ReadAsStream()` on that response reads it. The `...` is a placeholder for the skill's fields.

```csharp
new ContainerParams { Skills = [new SkillParams { ... }] }
```